**Q: If the SDK's streaming helper hands me a finished message object, every tool call inside it is complete, right?**

That assumption is unsafe. The final message from a Claude SDK stream helper can end with a `tool_use` block whose input is incomplete. Run tools only when `stop_reason` is `tool_use`, and on a stream only after the `message_stop` event has arrived. A response from Claude Opus 5.6 or Claude Sonnet 5.6 that stops with `schema_enforcement_failed` fails that test, and its calls must not run.

Check your SDK version if you use the tool runner (beta). Older SDK tool runners can execute the incomplete call, so update the SDK. A few methods, such as `generate_tool_call_response()` / `generateToolResponse()`, still run it in current releases.